# A message to the Java team about Amazon Bedrock and Claude API version 2026-10-21

Hi all,

We have two Java applications that reach Claude through Amazon Bedrock, and only one of them can take API version `2026-10-21` now. Bedrock supports that version for Claude 4.7 and later models, and for nothing older.

**Ticket router (a Claude 4.7 or later model on Bedrock): upgrade.** Raise `com.anthropic:anthropic-java` to 3.0.0, the first Java release whose requests use `2026-10-21`. The router also depends on `anthropic-java-bedrock` and `anthropic-java-mcp`, so bring both to 3.0.0 in the same change. Six companion artifacts have a 3.0.0 that goes with `anthropic-java` 3.0.0:

- `anthropic-java-bedrock`
- `anthropic-java-vertex`
- `anthropic-java-aws`
- `anthropic-java-foundry`
- `anthropic-java-google-cloud`
- `anthropic-java-mcp`

If you find any other one from that list in the router's build, it moves as well.

**Catalog tagger (a model numbered 4.6 on Bedrock): hold.** Its calls must remain on the API version they use today. For an SDK application, that means leaving the SDK version alone, so please keep the tagger out of any bulk bump to 3.0.0. The small script that calls the same 4.6 model on Bedrock and sets the API version itself falls under the same rule, and it continues sending its current value.

The tagger's route forward has a fixed order. First we switch it to a Claude 4.7 or later model. Only then can its calls move to `2026-10-21`, at which point it follows the router's steps.

Thanks,
Platform team